Ascending or descending results are available on those Claude API list endpoints that support sorting. A client that starts paging in one direction needs to keep that direction on every follow-up request, because each opaque `page` cursor works only with the sort direction under which it was created. The query parameter that controls the direction is `order`, and its values are `asc` and `desc`.